Two integrations that can be pointed at ES256 for the Sign in with Claude beta are Spring Security and WorkOS. In Spring Security's OAuth 2.0 login, the expected algorithm comes from a resolver, which is configured to return ES256 (see https://docs.spring.io/spring-security/reference/servlet/oauth2/login/advanced.html). On WorkOS, open the OIDC connection, go to **Advanced settings**, and select ES256 for the WorkOS setting called **ID token signing algorithm** (see https://workos.com/docs/integrations/oidc).